A developer at a small advisory firm is reviewing the script behind a Word company profile and wants to know where the banner, headings and footer should come from. The profile was made with the tear-sheet skill in S&P Global's partner-built plugin, in the GitHub repository anthropics/financial-services. That skill supplies ready-made docx-js component functions and tells Claude to copy all of them, with their constants, into the generated Node.js script.

Claude is to call `createHeaderBanner(...)` instead of building banner paragraphs and tables by hand. It calls `createSectionHeader(...)` for every section title and never sets paragraph borders manually. The result of `createFooter(date)` is passed to the Document constructor's `footers.default` property. The skill describes these functions as the mechanism that enforces its style rules.

```javascript
function createHeaderBanner(companyName, leftFields, rightFields)
function createSectionHeader(text)
function createFooter(date) // e.g., "February 23, 2026"
```